**Comparing the Formats at Code w/ Claude 2026 Tokyo**

Attendees of Code w/ Claude 2026 Tokyo could take part in several kinds of activity, which differed in timing, access and language.

| Format | Timing | Access | Language |
|---|---|---|---|
| Founder stage and Builder stage talks | Scheduled morning and afternoon slots | Listed on the agenda | Primarily English, some in Japanese |
| Demos | All day | Drop in between sessions | Not separately specified |
| Office hours | All day | Advance sign-up | English |

A workshop sat beside the stage talks in the afternoon. Karan Sampath of Anthropic ran it from 14:00 to 14:45 Japan Standard Time under the title "Tool, skill, or subagent? Decomposing an agent that outgrew its prompt."

The clearest difference between the two all-day formats was planning. A visit to a demo needed no reservation, but a slot in office hours had to be claimed ahead of time. Language also separated office hours from the sessions: office hours were English, while the sessions mixed English with a smaller number of Japanese talks that the agenda labeled. Live simultaneous interpretation in both directions was on offer across the whole event.

Among the sessions was one on rewriting Bun in Rust, in which Jarred Sumner, the creator of Bun, described why his team did the rewrite and how dynamic workflows in Claude Code were used to do it.